A site reliability engineer at a video-streaming service sees that one workload can no longer authenticate in the staging workspace using its identity-provider token, while production still works. She suspects a settings change but has no change log.

The setting in question is an OIDC federation rule, which lets tokens from a trusted issuer authenticate as a service account, a user or an OAuth app. The Claude Compliance API activity feed records changes to it. `platform_federation_rule_workspace_removed` means a rule was disabled for a workspace, and `platform_federation_rule_workspace_added` means it was enabled for one. Edits to the rule appear as `platform_federation_rule_updated`, and archiving as `platform_federation_rule_archived`.

Since only one workspace is affected, she checks that type first:

```http
GET /v1/compliance/activities?activity_types[]=platform_federation_rule_workspace_removed
```